Users of a warehouse operations agent notice odd stalls. Sometimes it pauses ten minutes with no job in progress, and sometimes a quick `check_stock` lookup sits behind a long pause. The code sleeps whenever `claude-opus-5-6` calls `wait`.

That tool (`wait_20261101`) belongs to async tools on the Claude Messages API, where slow calls get a `status: "running"` result first. Holding a `wait` call means leaving it unanswered for a while, and two cases call for skipping the hold:

- No call is running. No result can arrive, and the model can call `wait` even then.
- The response also calls another tool. One message answers every call of a response, so holding would delay that tool's first result. A server tool call or an MCP connector call with no result counts too.

In both cases, the application answers `wait` without holding. With nothing running and no late result, Anthropic recommends the content `No call is running.`